**A GitHub option that unified Claude accounts can't use**

An account whose message box no longer shows separate **Chat** and **Cowork** choices is on the unified Claude experience, which runs chat and Claude Cowork in a single conversation. One feature that this setup doesn't support is **Add from GitHub**. The limit applies wherever the unified experience is active: Pro, Max, and Ultra plans, and Team and Enterprise organizations that have enabled **Chat and Cowork unified**.